**Search three sites, fetch from one**

Perhaps you want an agent's search results drawn from three trusted documentation sites, while the only pages it needs to retrieve are on your help center. Claude Managed Agents (beta) supports that split, since each web tool carries a separate allowlist. The three sites go on the `web_search` list as places you want results from, and the help center alone goes on the `web_fetch` list. Both lists use the field `allowed_domains` (Java and PHP: `allowedDomains`; C# and Go: `AllowedDomains`).